`claims.ref` ties a Workload Identity Federation (WIF) rule to one branch of a GitHub repository. Set it to `refs/heads/main`, or to your release branch, inside the rule's `match` block, and GitHub Actions runs from pull requests or feature branches no longer match, so they cannot exchange their identity token for Claude API access through that rule. The branch chosen should be a protected one.

```json
"match": {
  "subject_prefix": "repo:your-org/your-repo:*",
  "claims": {
    "ref": "refs/heads/main"
  }
}
```